An engineering team at an industrial pump maker has designed a new sealing process, and the product lead asks in-house patent counsel whether someone else's patents might stand in the way. Counsel wants an organized early look before deciding how much deeper analysis the project needs.

IP Legal, an intellectual property plugin listed in the Claude marketplace, has a skill for this called `fto-triage`. FTO stands for freedom to operate, and the skill performs freedom-to-operate triage: a structured first look at potentially blocking patents. It is meant for use when a product, process or feature is being evaluated for blocking patents, so a manufacturing process like the sealing method is within its scope.

One limit matters when counsel reports back. The triage is not an FTO opinion, so the product lead should hear it described as a first look and not as a conclusion that the process is free to use.